Hamid's nightly job at a manufacturing company exports what each role can do, yet one broad role always shows exactly 20 entries. He suspects the list is cut short.

He is probably reading only the first page. The Claude API's List RBAC Role Permissions endpoint (Claude Enterprise organizations only) returns 20 items per page by default. A response with `"has_more": true` means further permissions exist, and `next_page` holds an opaque cursor such as `"eyJjdXJzb3IiOiAicmJhY19yb2xlXzAxIn0"`. Hamid passes that string as the `page` query parameter on the following request:

```bash
curl "https://api.anthropic.com/v1/organizations/rbac_roles/$RBAC_ROLE_ID/permissions?page=eyJjdXJzb3IiOiAicmJhY19yb2xlXzAxIn0" \
    -H 'anthropic-version: 2026-10-21' \
    -H "Authorization: Bearer $ANTHROPIC_API_KEY"
```

His job repeats this with each new cursor until `has_more` is false. Raising `limit`, which ranges from 1 to 1000, fits more items on each page.